A missing scan history or schedule, absent links to fix pull requests, no original discovery date and no record of who dismissed a finding are all expected in certain projects, because none of those were copied. What carried over was each finding's status, the note on any dismissed or fixed finding, and, where possible, the owner, members and sharing. This pattern marks a project moved from the earlier version to the new experience of Claude Security (beta, Enterprise plans).